**Q: We don't have Limble or any other maintenance system connected. How much do we lose with data-consolidate?**

Little. For the data-consolidate skill in Claude for Manufacturing, having no live CMMS (maintenance management system) connector, Limble being the worked example, is the default and counts as a minor degradation. The CMMS is one of roughly ten inputs, and assets and maintenance work orders arrive in the same scheduled export as everything else, so the skill treats them identically.

One thing does change: maintenance data inherits the export's freshness instead of being live. The skill tells Claude to name that explicitly in the freshness banner of the data quality report, so nobody reads exported maintenance history as this morning's tickets.